A trainer is about to show thirty new hires how to use a connector in Claude Desktop. Five minutes before the session, a tenant administrator finishes configuring that connector in the Claude for Government portal. The trainer's app has been open since morning, and he doesn't want to stand in front of the room waiting for it to catch up.

He can quit Claude Desktop and open it again. The app re-checks Claude for Government for configuration changes every time it launches, so a restart asks for the current settings without waiting for the timer. That launch check is in addition to the periodic one, which runs about every 10 minutes, or about every 30 minutes on Claude Desktop versions earlier than 1.46388.1. Attendees whose apps are closed need no extra step, since opening Claude Desktop at the start of the session performs the same check.